When the API stops accepting a beta value that a vault credential sends in the `anthropic-beta` header, the fix in the Anthropic Terraform provider is to correct the list of values and then run `terraform apply -refresh=false`. That header always includes `managed-agents-2026-04-01` along with any `betas` set on the provider. Extra values for the credential come from the optional `betas` argument of `anthropic_beta_vault_credential`, and editing that list alone is applied in place.